Seedance 2.0 Reference-to-Video (R2V) reads its inputs as positional labels, as documented by the QuickDesign skill in anthropics/claude-plugins-community. Each QuickDesign CLI reference flag takes a URL or path, and the order of the flags sets the label numbers.

| Flag | Label |
|---|---|
| `--reference-image <url\|path>` (repeatable) | `@Image1`, `@Image2`, ... |
| `--reference-audio <url\|path>` (repeatable, max 3) | `@Audio1`, `@Audio2`, `@Audio3` |
| `--reference-video <url\|path>` (repeatable) | `@Video1`, `@Video2`, ... |

The audio flag is the one with a stated maximum, three.